A task with a 1M-token budget fits inside a single 1M-token context window, so its history does not need to be summarized along the way. For that reason, the Claude Cookbook of June 25, 2026 noted, the then-latest Claude model card gave its DeepSearchQA result with compaction off. The same card's result that used compaction, with a total budget of 3M tokens, was for the other agentic search benchmark, BrowseComp.